Before a vendor review meeting, Adaeze, a procurement analyst at a retail chain, has to summarize on one slide what a plugin for overseeing the company's APIs and AI agents actually offers. The plugin is MuleSoft's, listed in the Claude marketplace.

The listing names four key features of the MuleSoft MCP (Model Context Protocol) server: Scan, Discover, Govern and Monitor. Each comes with a short description. Scan automatically surfaces services without manual cataloging. Discover lets users search and browse APIs, agents, MCP servers and LLMs in one place. Govern applies and enforces policies across the full landscape. Monitor tracks traffic, cost and performance in a consolidated view. Adaeze can use those four names as her slide's headings, attributing the descriptions to the MuleSoft listing.